A developer at a logistics firm, Kwame, wired autocomplete for port names into his MCP server. When a dispatcher types a single letter, his code finds about 400 matching ports and puts every one of them in the response.

That response breaks a rule of the Model Context Protocol 2026-07-28 schema. A server answers a `completion/complete` request with a `CompleteResult`, and the suggestions go in `completion.values`, a required array of strings that must not exceed 100 items. Kwame has to cut his list to 100 entries or fewer before sending it.

The dispatcher's client can still learn that the list is partial. The same `completion` object has an optional `total` field for the number of options available and an optional `hasMore` flag, so Kwame can send 100 names with `"total": 400` and `"hasMore": true`.